**Five medium-risk sessions today, no email and no pause. Broken?**

*Automatic pause and email are both configured for risk detection on our self-hosted Claude Managed Agents server. I expected something to fire.*

That result fits the triggers, which are tied to high-risk sessions. A high-risk session is one where the agent did something risky, found a way to do it, or attempted to.

The email goes out when a daily check finds new high-risk sessions. With automatic pause turned on, the server pauses an agent when a check finds three or more high-risk sessions in 24 hours. Medium risk means the agent tried something risky but was blocked, and neither trigger is defined by those sessions. Your five sessions are still worth reading.